A dashboard for a fleet-maintenance chatbot shows a green "Connected" badge beside each customer. One trucking company disconnected days ago and still shows green. The developer searches for a notification to subscribe to and combs the team inbox for a notice.

Neither exists. The chatbot uses Linked billing, the beta Claude Platform OAuth feature that bills Claude API usage to a customer's Claude organization. Customers unlink on the Linked platforms page in their own Claude Console, outside the app, and Anthropic doesn't tell the developer: there is no webhook event and no email. The email about the unlink goes to the customer's Admin and Billing members. The app must check for itself whether customers are still linked, and the team decides how often. After an unlink, the profile reads **Unlinked** on the developer's User profiles page, and billed requests are typically refused with `user_profile_billing_not_authorized` within about 10 seconds.